The summary option of the thinking `display` field on the Claude API streams a readable account of the model's thinking, and it is the option suited to a chat UI. Its usefulness as a way to fill the wait depends on when it arrives. On some models the summary is delivered only when thinking ends, and in that case it covers none of the silent period. Measuring the time until the user first sees anything shows whether it helps.